# Decision Guide: When to Use Claude's Voice Mode

Anthropic presents voice mode in the Claude apps as a sounding board for problems that are hard to work through by typing. The company reports that after hands-free conversation arrived earlier in 2026, users moved past quick questions and spent longer sessions talking through real business problems. The cases below match common situations to uses that Anthropic described with its July 23, 2026 update.

**A high-stakes conversation is coming.** Practice it aloud, as for an important pitch meeting, and ask Claude for feedback on your communication style. For a client pitch, ask Claude to find the gaps in your logic.

**You face a choice or want to examine how you work.** Anthropic lists deciding between multiple offers and reviewing your own process out loud among the purposes of voice mode.

**You need new ideas.** Brainstorm items for a product roadmap, then ask Claude to validate them with competitive research.

**You want to explain a result.** Ask Claude to help evaluate a few different hypotheses, for example about why your last video went viral.

**You have already decided.** Ask Claude to act in a connected tool, which is a service you have linked to it. Anthropic's examples are:

- pushing a Google Calendar meeting by 30 minutes when you are running late;
- turning a client pitch conversation into a one-pager in Canva;
- summarizing the day's emails and drafting replies to the most critical ones.

Claude asks permission before it uses a connected tool.